**Where Artifact setting changes show up**

An organization's settings for Artifact presence, external sharing and publishing are each reported separately when they change. The Compliance API places them in the `updates` array of a `ClaudeOrganizationSettingsUpdated` activity, with a boolean or null in `previous_value` and `current_value`. A presence change is typed `artifact_presence_enabled`, an external sharing change is typed `artifact_external_sharing_enabled`, and a publishing change is typed `artifact_publishing_enabled`.